**Self-test: paging through session transcripts with the Compliance API**

**1. What separates a local session from a remote session?**
Where it runs. In the terms of the Claude Compliance API, a local session runs on a user's machine and a remote session runs in the cloud.

**2. A client reading a very large local session gets a 400. Its parameters are all valid. Is that possible?**
It is. The local session messages endpoint can return 400 Bad Request when a page of a session's transcript is too large to read. The response carries `transcript_page_read_limit_exceeded` in `error.details.error_code`.

**3. Why does that error code matter when the status is already known?**
A few Compliance API responses have the same status code and the same `error.type`. The value in `error.details.error_code` tells them apart when the response includes one. When it does not, the message is the distinguishing feature.

**4. The client next gets a 429 on another page. What are the steps?**
Read the `retry-after` header of the 429 Too Many Requests response, wait the number of seconds that it gives, and retry. The pagination cursor, the client's record of its place in the results, is not advanced.

**5. Compare the handling of the two failures.**

| Response | Send the same request again? |
| --- | --- |
| 400 with `transcript_page_read_limit_exceeded` | No |
| 429 | Yes, after the `retry-after` seconds, from the same cursor |

A paging loop therefore needs separate branches for them. The 429 branch waits and repeats the call. The oversized-page branch must not repeat it.